**Q: We run Claude Platform on AWS. Do I archive a memory store with the same bearer-token request to api.anthropic.com?**

No, the AWS example differs in host and authentication. It targets `aws-external-anthropic.$AWS_REGION.api.aws`, signs the request with AWS SigV4 credentials, and names the workspace in a header:

```bash
curl https://aws-external-anthropic.$AWS_REGION.api.aws/v1/memory_stores/$MEMORY_STORE_ID/archive \
    -X POST \
    -H 'anthropic-version: 2026-10-21' \
    -H 'anthropic-beta: agent-memory-2026-07-22' \
    --aws-sigv4 "aws:amz:$AWS_REGION:aws-external-anthropic" \
    --user "$AWS_ACCESS_KEY_ID:$AWS_SECRET_ACCESS_KEY" \
    -H "x-amz-security-token: $AWS_SESSION_TOKEN" \
    -H "anthropic-workspace-id: $ANTHROPIC_AWS_WORKSPACE_ID"
```

The access key pair goes in `--user`, the session token in `x-amz-security-token`, and the workspace ID in `anthropic-workspace-id`. Memory stores, the workspace-scoped containers for agent memories, are in beta, and archiving one is irreversible.